**True or false: five claims about Claude tool use in Go**

Each claim concerns the beta tool runner in Anthropic's Go SDK, which automates the loop of calling Claude and executing tools.

**1. "The runner accepts async tools."**
False. It has no support for them. Async tools take a manual loop, and that loop follows the dedicated async-tools pattern, not the ordinary manual tool loop.

**2. "Streaming requires giving up the runner."**
False. A streaming variant exists: `NewToolRunnerStreaming()` constructs it and `AllStreaming()` iterates over it.

**3. "A tool's schema can come from a struct."**
True. The SDK generates it automatically from `jsonschema` tags:

```go
type GetWeatherInput struct {
    City string `json:"city" jsonschema:"required,description=The city name"`
}
```

**4. "Every MCP server is attached through the Go `mcp` package."**
False. That package wraps tools from a Model Context Protocol session that the application opens for itself. When the server is remote and the Claude API can reach it, the feature to look at is the MCP Connector.

**5. "One entry in `Betas` unlocks both mid-run tool changes and compaction."**
False. Each has its own entry. `AddTools(tool)` and `RemoveTools(tool)`, which alter the tool set during a run, need `anthropic.AnthropicBetaInlineTools2026_09_15`. `CompactBeforeNextTurn`, which replaces the history with a summary, needs `anthropic.AnthropicBetaCompact2026_09_04`. A program that uses both features lists both constants.